While a content scan is pending, a member can go on using the plugin version they had before the latest Git sync. This behavior for member-owned plugins was announced on January 7, 2027, and organizations receive it gradually rather than all at once. Review your Plugins API code for it: logic that equates "newest" with "served" must change, and so must logic that reads the plugin's scan result to detect an update that failed.